**Outlook writing style guide and identity in Claude for M365**

The writing style guide in Claude for Outlook needs a per-user key and, unlike chat history, has no per-installation fallback. With neither a Claude account sign-in nor a Microsoft Entra ID identity that Office can read, no such key exists. In that state the add-in does not learn a style from sent mail, does not offer the "Learn my writing style" button, and does not send a style guide that an earlier version built. Text typed by the user into the Writing style field continues to work.